# Five mistaken assumptions about Sign in with Claude

Sign in with Claude is a Beta Service, and its behavior can change during the beta. Each belief below produces a faulty integration.

**"Finding the callback's `state` in my database proves it's valid."** The `state` is the random value stored when sign-in starts, and the copy to compare must come from the browser's own session. Searching by the value in the URL lets a forwarded link sign your user in as another person.

**"`access_denied` means the user said no."** It also appears when the user can't approve the request. For any `error`, stop and report that the sign-in didn't complete.

**"I can swap my authentication library's token request for a hand-written one."** The library might then skip security checks. The request is a JSON POST from the back end to `https://auth.claude.com/v1/oauth/token`, which keeps the ID token out of the browser. Its fields are `grant_type` (`authorization_code`), `code`, `code_verifier`, `redirect_uri` and `client_id`. Apps that authenticate with a client assertion, a JWT from their identity provider, add `client_assertion` and `client_assertion_type` (`urn:ietf:params:oauth:client-assertion-type:jwt-bearer`).

**"An unfamiliar `sub` always means a new account."** The `sub` claim identifies the user to your app, but the person may already have an account. Check for the same email address, which requires the `email` scope. Only when no account has it do you present your privacy policy and terms, create the account, store the `sub` and start a session.

**"`email_verified` is either true or false."** It is `true` or absent. With `true`, use the account that has the address, with no login required. When it's absent, demand one login to that account, even from a browser already logged in to it, and don't link any other account that the user logs in to.